Marta manages the platform team at an online education company. Her five engineers want to let Anthropic learn from their Claude Code sessions, and she pictures switching this on for just those five as a quiet trial, with the rest of the organization left as it is.

Anthropic's Development Partner Program, the optional way for eligible organizations to share Claude Code sessions for improving Anthropic's services and training its models, has a wider scope than that. The setting applies to all members of the organization. Enrollment is also visible: every member is informed that the organization has joined the program. Marta should therefore treat it as an organization-wide decision. On prepaid billing, the person who joins must be an admin authorized by the organization to enter into agreements.